**Mixed fleet here: most of our research preview MCP tunnels in Claude Enterprise show a Beta token, but one banner reads "This is a beta tunnel." A Tunnels API key may have leaked. Is that one treated like the rest?**

No. After an Owner revokes the active keys, the tunnels with a Beta token have that token rotated. The tunnel marked "This is a beta tunnel" follows the beta tunnel steps: an Owner revokes the active Tunnels API keys, removes each custom connector that points at the tunnel domain in **Organization settings > Connectors**, and archives the tunnel. You then contact your Anthropic account team. Archiving is permanent.

The exposed-key response isn't complete at that point. Its last step is a check of each tunnel.